# Five mistaken beliefs about Claude Managed Agents, corrected (PHP SDK)

In Claude Managed Agents, an agent is a stored configuration (model, system prompt, tools) and a session is a run that uses it. The PHP SDK reaches both under `$client->beta`.

**"Updating an agent edits it in place."** Each version of an agent is immutable. An update that changes the agent adds a new version, and the returned object reports it:

```php
$updatedAgent = $client->beta->agents->update(
    $agent->id,
    version: $agent->version,
    system: 'You are a helpful coding agent. Always write tests.',
);
echo "New version: {$updatedAgent->version}\n";
```

**"A session can come first."** The agent must already exist, because the session points at it. Passing `agent: ['type' => 'agent', 'id' => $agent->id, 'version' => $agent->version]` to `$client->beta->sessions->create()` names both the agent and one particular version of it.

**"A general-purpose agent should have the web, just in case."** General-purpose and open-ended jobs are the ones that keep `web_fetch` and `web_search` off. Enable them only when the job as described needs the web. Each has its own entry in the toolset's `configs` array, `BetaManagedAgentsWebFetchToolConfigParams::with(enabled: false)` and `BetaManagedAgentsWebSearchToolConfigParams::with(enabled: false)`, and `enabled: true` switches one on. These `::with()` forms need PHP SDK 1.0.0 or later; earlier versions require a `type:` argument on most such calls.

**"With nobody around, approve everything so the run keeps moving."** Under the `auto` permission policy a tool call can pause for approval. If no person is watching, the event loop answers `deny`. Replying `allow` to every paused call is never correct.

**"The trace link is the same for every API key."** The URL `https://platform.claude.com/workspaces/default/agents/sessions/{$session->id}` fits only a key in the Default workspace. Any other key needs its workspace ID where `default` stands.